Pricing a credit default swap (CDS), computing expected loss, or estimating credit value at risk (VaR) with a Vasicek model or a Monte Carlo simulation are among the tasks that pyvar's credit-risk functions handle. The same set reaches IRB and standardised capital, SA-CCR counterparty calculations, the CVA, DVA and FVA valuation adjustments grouped as XVA, and the PD/LGD/EAD parameters. All of these are available through the `pyvar-credit-risk` skill in the Pyvar Credit Risk plugin on the Claude plugin marketplace.